Two questions decide whether to skip building a sandbox for Claude's tool-calling scripts. First, is the application on a supported platform and model, for instance Claude Sonnet 5.6 on the Claude API with code execution tool version `code_execution_20260120` or later? Second, can it do without operating its own execution environment? If both answers are yes, use Anthropic-managed programmatic tool calling: a tool definition enables it, with no infrastructure for the developer to operate. Claude Haiku 4.5 fails the first test, since it accepts that tool version but doesn't support the feature.